`instructions` on a Claude Managed Agents dream are a poor vehicle for line-level commands. A dream (research preview on the Claude API) performs a synthesis pass over its input memory store and session transcripts; it does not act as an editor on the store's text. Directives such as "change sentence X to Y" or "fix the count in section Z" therefore generally produce no change. For targeted edits to individual memories, call the Memory Stores API directly on the output store.